**I heard that mounting files in Claude Managed Agents only works with Opus models. We'd like to use `claude-haiku-4-5-20251001`. Out of luck?**

You're fine: `claude-haiku-4-5-20251001` is supported, and the beta file mounting feature of Claude Managed Agents is not limited to Opus. These are the supported model IDs, grouped by name:

- **Fable:** `claude-fable-5-2`, `claude-fable-5-1`, `claude-fable-5`
- **Mythos:** `claude-mythos-5-2`, `claude-mythos-5-1`, `claude-mythos-5`, `claude-mythos-preview`
- **Opus:** `claude-opus-5-6`, `claude-opus-5-5`, `claude-opus-5`, `claude-opus-4-8`, `claude-opus-4-7`, `claude-opus-4-6`, `claude-opus-4-5-20251101`
- **Sonnet:** `claude-sonnet-5-6`, `claude-sonnet-5-5`, `claude-sonnet-5`, `claude-sonnet-4-6`
- **Haiku:** `claude-haiku-5-5`, `claude-haiku-4-5-20251001`

That makes 20 models in total, two of them Haiku. The beta header for the feature is `managed-agents-2026-04-01`.